**Switching fast mode for one Claude Code session**

A user who wanted fast mode on, or off, for just the Claude Code session in progress gained a shortcut on January 5, 2027. Version 2.1.359 added a toggle whose effect covered that session and no other. To use it, run `/fast` to open the dialog and press `s`.